The cloud is the default place where analysis code executes, and your own computer, server, lab machine, or cluster are the alternatives. Those are the choices in the current Claude Science, which is part of Claude. Former users of the closed Claude Science desktop app will remember a different arrangement, with code running on their computer or a Linux server and on remote compute they connected.